`enforcement_status[]` is a list filter for Claude API user profiles. Passing these two values selects the profiles that have an open enforcement action (a restriction or ban):

```
enforcement_status[]=restricted
enforcement_status[]=banned
```

A response might hold fewer profiles than `limit`, or none, before the list ends, so request pages until `next_page` is `null`. The filter returns a `400` if the request's `anthropic-beta` header has `user-profiles-2026-09-04` or an earlier user profiles beta.